`video-management.md`, the Video Management reference in the rest-api skill of the partner-built Zoom plugin for Claude, is intended for endpoint discovery and inventory. Its methods and paths are generated from the `paths` object of the official Zoom API Hub. The file separates its role from that of the skill's `../examples/` directory, which is meant for orchestration patterns and should not be treated as the canonical source of path names.